**Zocks Advisor Intelligence: the plugin and its two relationship skills**

Zocks Advisor Intelligence is a plugin in the Claude marketplace that gives financial advisors seven skills. Its listing describes them as built exclusively on Zocks' structured meeting intelligence. The dependency is strict: each skill needs the Zocks MCP (Model Context Protocol) connection and refuses to run when that connection is missing. An uploaded transcript is not accepted in its place, and neither is a different connector.

The seven skills are client-attrition-risk, client-behavioral-profile, client-journey, held-away-radar, household-review-pack, next-best-action and tax-opportunity-scan. The first two concern the state of the relationship between advisor and client, and they work at different scales.

Attrition means the loss of clients, and client-attrition-risk looks for it across an advisor's own book of clients. It finds the people the advisor is quietly losing. The households it considers are those that have stayed silent longer than their usual rhythm, and it ranks them by factors such as how they felt last time.

The narrower of the two is client-behavioral-profile, which takes a single advisory client or household and reads it in two ways. One reading is a fast temperature check that classifies the relationship as cooling, steady or warming. The other is a full behavioral profile, which covers what motivates the client, among other things.

Put side by side, client-attrition-risk compares many households and returns a ranking, while client-behavioral-profile examines one client or household and returns either a quick reading or a fuller portrait.